**Quick check on the Claude API's beta usage analytics types: `BetaAnalyticsUsageMetrics` is where a single row's token usage lives, right?**

Yes. In the Claude API's beta organization analytics usage endpoint, `GET /v1/organizations/analytics/usage`, the `BetaAnalyticsUsageMetrics` object is defined as "The token usage of one row." It has a different job from `BetaAnalyticsUsageGroup`, which carries the dimension values that the row is broken out by, each null unless its dimension is in `group_by[]`. The endpoint itself, named "Get Token Usage By Dimension", gets token usage across a date range, so the metrics object is the type to look at for the token usage of any one row.